`data.type` is the field that a Claude Managed Agents (beta) webhook handler switches on after parsing the body; it then fetches the resource by ID. Any `2xx` response acknowledges the event. A `3xx` disables the endpoint at once, while other failures are retried. In this Python SDK snippet, `event` is the parsed webhook event, `client` is an `anthropic.Anthropic()` instance, and `notify_user` is your own function:

```python
if event.data.type == "session.status_idled":
    session = client.beta.sessions.retrieve(event.data.id)
    notify_user(session)
return "", 204
```